**Five mistaken beliefs about Claude models that reject forced tool use**

Forced tool use means setting the Claude API's `tool_choice` to `{"type": "any"}` or `{"type": "tool", "name": ...}`. Claude Fable 5.1 and 5.2, Mythos 5.1 and 5.2, Opus 5.5 and 5.6, and Sonnet 5.5 and 5.6 return a 400 for either value. These misreadings of that rule cause avoidable bugs.

**"Only live message requests are affected."** A `count_tokens` call carrying a forced value gets the same 400, and so does a request sent through Batches.

**"`tool_choice` is useless on these models."** Two values remain. `{"type": "auto"}` lets Claude decide, and `{"type": "none"}` prevents every tool call, which suits a turn that should produce text only.

**"`disable_parallel_tool_use` gets me one call."** Placed in `tool_choice` beside `auto`, the flag permits one call at most, and a response may contain none. A guaranteed single call needs the flag together with `any` or `tool`, a pairing that these models cannot take.

**"`strict: true` went away along with `any`."** Only the combination of `strict: true` and `any` is limited to models that accept forcing, such as Claude Opus 5. On the rejecting models, set `strict: true` on the tool and send `auto`; the arguments follow the schema when `stop_reason` is `tool_use`.

**"I can no longer get JSON back."** Some code defined a tool that was never run and forced it so that the arguments could be read as JSON. On Claude Opus 5.6, Claude Sonnet 5.6 and the other listed models, structured outputs do that job, configured through `output_config.format`.